Nothing changed when Aisha, a teaching assistant, tried her new Claude Code mod for rounded chat bubbles in the Desktop app's Code tab. She has been editing values at random to see what sticks.

One possible cause is that `$.theme.set` rejected her `style` object. Catching the error and writing it to the transcript shows why:

```javascript
try {
  await $.theme.set({ style })
} catch (error) {
  $.ui.log(error.message)
}
```

The wording of the error points to the fix. If it includes `theme.set does not know the attribute "style"`, she updates Claude Code in the app that shows the error; message styles need v2.1.329 or later in the Code tab. If it names a property instead, as in `style.Text.fontSize is a number of points, 11 to 28`, the value is the problem, and she changes that property to something the message allows.